**Must every tool result set `is_error` to true or false?**

*I'm defining a typed struct for replies to Claude's tool calls.*

Make it optional. In the Claude API, a `tool_result` block has `type` set to `tool_result` and a `tool_use_id` containing the `id` of the `tool_use` block that it answers. Both `content` and `is_error` can be left out, so this empty result for a custom tool is valid:

```json
{ "type": "tool_result", "tool_use_id": "toolu_01A09q90qw90lq917835lq9" }
```

Set `is_error` to `true` in two situations: the tool failed, or the call was invalid. The error message can go in `content`:

```json
{
  "type": "tool_result",
  "tool_use_id": "toolu_01A09q90qw90lq917835lq9",
  "content": "ConnectionError: the weather service API is not available (HTTP 500)",
  "is_error": true
}
```

Results for computer use and browser use member tools must also echo `toolset_name`.